In a newsroom research tool, reporters query a photo archive and a wire feed, each hosted on its own remote MCP tool server. The developer lists both servers in the request, writes a single toolset entry hoping that it covers the pair, and gets a validation error.

The Claude Messages API's MCP connector (beta `mcp-client-2025-11-20`) pairs servers and toolsets one to one. Every server in `mcp_servers` must be referenced by exactly one `mcp_toolset` entry in `tools`, and each entry's `mcp_server_name` must match a `name` in `mcp_servers`. A server whose toolset is omitted is rejected as a validation error.

For the Python SDK's `client.beta.messages.create(...)`, the corrected arguments are:

```python
mcp_servers=[
    {"type": "url", "url": "<archive URL>", "name": "photo-archive"},
    {"type": "url", "url": "<wire URL>", "name": "wire-feed"},
],
tools=[
    {"type": "mcp_toolset", "mcp_server_name": "photo-archive"},
    {"type": "mcp_toolset", "mcp_server_name": "wire-feed"},
],
```